Hoping to save money in an IT troubleshooting agent, a developer wrote logic that switches transcript reuse for the consulting model on and off as a ticket gets busier or quieter. Costs haven't improved, and some requests fail right after a switch.

The logic is toggling the `caching` field of the advisor tool (beta) on the Messages API. That field caches the transcript read by the advisor, the higher-intelligence model that the working model consults. Turning it off and on mid-conversation causes cache misses. Each toggle is also an edit to the request's `tools`, and that edit can make the next request return a 400 error.

The fix is to set `caching` once and leave it for the whole conversation. The developer can decide when the ticket opens: enable it for long loops, where roughly three or more advisor calls are expected, and keep it off for short tasks.